Users of an agent don't have to face silence during a build that lasts minutes. On the Claude Messages API, Claude can say what is going on while the tool runs, and it can reply when the user sends another message before the build is done. The application makes this possible by answering the slow call right away with a `status: "running"` result and supplying the outcome afterward, which is the async tools feature.